A risk analyst covers a book that mixes shares, index positions, futures and currencies. She needs volatility analysis on several of them and is unsure how each instrument should be written.

The `/analyze-option-vol` command, part of the LSEG Financial Analytics Plugin in Anthropic's anthropics/financial-services repository, asks for the underlying in a format that depends on its asset class:

- Equities and indices use RIC format, such as "VOD.L@RIC" or ".SPX@RIC".
- Futures use RICROOT format, such as "ES@RICROOT" or "CL@RICROOT".
- FX uses an ISO currency pair, such as "EURUSD" or "USDJPY".

The equity and futures examples end in a suffix that names the format, while the currency pairs carry no suffix. The underlying is the command's only required input, and its asset class also decides which volatility surface tool the command calls next.